**Pre-launch checklist: what a Claude API agent carries in every request, and what it keeps elsewhere**

Before shipping a multi-turn agent on the Claude API, go through its prompt and decide where each piece of information belongs.

- **Is the fixed context small?** Two patterns let an agent's capabilities grow while the always-present context stays small, by loading detail on demand. Tool search does so for tool schemas, and Skills do so for task-specific instructions. Check whether either applies.

- **Are occasional instructions packaged as skills?** A procedure such as "how to format the quarterly report" matters only when that task comes up. Make it a skill, which is a folder with a `SKILL.md` file. Its description is in context by default, and Claude opens the full file once a task calls for it.

- **Are prompt cache breakpoints placed for multi-turn use?** The recommended arrangement has two parts: a single explicit breakpoint on the static system prefix, and top-level automatic caching to cover the conversation tail. Confirm that automatic caching is available in your setup, because the second part applies only where it is.

- **Does any state need to outlive the conversation?** If the agent should pick up tomorrow where it stopped today, use memory. Claude reads and writes files in a memory directory, and the contents survive process restarts.

- **Is the memory storage implemented?** The Anthropic-provided memory tool is client-side. Claude works with a `/memories` directory, and your application supplies the storage backend behind it.